**Putting something into Claude's prompt cache is free and you only pay on retrieval, correct?**

No. Storing content is billed as a cache write, and it costs more than ordinary input. A cache valid for 5 minutes costs 1.25x the model's base input price, and a cache valid for 1 hour costs 2x. On Claude Opus 5.5, where base input is $4 per million tokens, that is $5 per million for a 5-minute write and $8 per million for a 1-hour write.

The premium is recovered through cache reads, which cost less than standard input by an amount that varies by model. The 5-minute cache saves money after one read, and the 1-hour cache saves money after two.